**How do I fetch a Claude Message Batch on the Anthropic-managed Google Cloud setup? Not sure about the URL or the auth.**

On Google Cloud (Anthropic managed), call the Retrieve a Message Batch endpoint through `claude.googleapis.com` and use a gcloud access token as the Bearer token:

```bash
curl https://claude.googleapis.com/v1/projects/$ANTHROPIC_GOOGLE_CLOUD_PROJECT/locations/global/workspaces/$ANTHROPIC_GOOGLE_CLOUD_WORKSPACE_ID/invoke/v1/messages/batches/$MESSAGE_BATCH_ID \
    -H 'anthropic-version: 2026-10-21' \
    -H "Authorization: Bearer $(gcloud auth application-default print-access-token)"
```

The URL carries your project, the `global` location and your workspace ID. After `/invoke` comes the usual path, `/v1/messages/batches/$MESSAGE_BATCH_ID`, ending in the ID of your batch. The shell runs `gcloud auth application-default print-access-token` and places its output in the `Authorization` header.